Jonas, a new account executive, hears that colleagues ask Claude about their Salesforce records from Claude Desktop. On his own laptop nothing is connected yet. His admin has already added the Salesforce plugin marketplace and the `salesforce` managed MCP server, so the remaining steps are his.

He opens **Plugins** in Claude Desktop and finds the section that carries the marketplace's name. There he selects the Salesforce plugin and clicks **Add**, which installs it. In the standard setup each user does this installation once.

Installing is only the first half. Jonas goes back to **Plugins**, looks under **From your organization**, and clicks **Add** next to **salesforce**. He then signs in to Salesforce in the browser. With the plugin installed and Salesforce's hosted MCP server connected, Claude can work with his organization's Salesforce records.